**Worked example: two requests handled through Botify MCP**

Consider a team member who has added the Botify plugin from the Claude marketplace. Botify says that its Botify MCP, an MCP (Model Context Protocol) connection, ties assistants such as Claude, ChatGPT and a company's own assistants directly to Botify, so that anyone on a team can get answers and get work done without opening the platform. The two requests below are illustrative.

**First request: a tool across many pages.** The team member asks Claude to run a Botify MCP tool on a large number of URLs. Running a tool on many URLs is one of the situations the plugin's botify-mcp skill is written for; the user being on the Botify MCP is another. The skill directs Claude to call the tool correctly and to fan it out using batch_run. The stated purpose of fanning out this way is that lists of URLs or rows never enter the conversation.

**Second request: a question about stored data.** Next, the team member asks something that depends on Search Console data. This falls under the botify-tables-sql skill, which queries Botify's data warehouse. The query is written in BigQuery Standard SQL and goes through the Botify MCP tables_* tools. A question about crawl data, logs or AI visibility would follow the same path, because the warehouse data that the skill covers includes those three categories too. The skill then applies the results to SEO (search engine optimization) and GEO (Generative Engine Optimization).